At a game studio, a producer tracks Claude's Slack setup in a spreadsheet and copies changes over by hand. The build engineer wants reviewed code in its place and needs to know which pieces Terraform can own.

For Claude Tag (beta, Claude Enterprise organizations only), the Anthropic Terraform provider offers three resources:

- `anthropic_beta_claude_tag_slack_channel` covers a channel's setup, settings, and removal.
- `anthropic_beta_claude_tag_slack_workspace` covers a Slack workspace's settings.
- `anthropic_beta_claude_tag_bundle_target` manages a Bundle target, the link that attaches a Bundle to a channel or workspace.

The studio's art and QA channels each become a channel resource, workspace-level settings go in a workspace resource, and every Bundle attachment in the spreadsheet becomes a Bundle target resource.